Profiles in the `ant` CLI for the Claude API remember the organization and workspace chosen at their first sign-in, and subsequent sign-ins under the same profile use them again. Running `ant auth login` a second time therefore doesn't move you anywhere new. There are two ways to work in another organization or workspace. Either sign in under a new profile, as shown below, or edit the existing profile's organization or workspace and then sign in once more.

```bash
ant auth login --profile work
```